**From launch to logout: where Claude Code 2.1.326 behaves differently**

This sequence follows one terminal session of Claude Code, Anthropic's agentic coding tool, and marks the changes from version 2.1.326.

**At launch.** The folder trust prompt lists by name the project settings files that Claude Code will load, and it marks those that run commands. If a settings file or `.mcp.json` holds broken JSON, the error points to the line and column.

**Running Bash commands.** Some commands now ask before they run, and they are refused where no one can answer. The sandbox for Bash has improved protections on macOS, Linux and WSL.

**Starting a server on Linux.** Claude's sandbox instructions now explain that only the command that started a server can reach it.

**Changing folders.** The trust prompt in `/cd` also names the project settings files to be loaded. The marking of files that run commands is part of the launch prompt.

**Working in the browser.** A long `browser_batch` call in Claude in Chrome has 150 seconds to answer. The earlier limit was 90 seconds, and the increase means fewer finished results are lost.

**Checking health.** `/doctor` reports findings while it is still working. Previously it said nothing until the full report was ready.

**Signing out.** Use `/logout` in the session, or run this command:

```bash
claude auth logout
```

Each now retries revoking the login in the terminal. When the server gives no confirmation, each tells you where to revoke it.